**How to go from a Slack channel ID to its stored Claude Tag settings (Python)**

This procedure uses the Claude Tag API, a beta for Claude Enterprise organizations. Slack's IDs and the API's IDs are different, so reading a channel takes a lookup followed by a get.

**Step 1: Filter the channel list.** Call List Slack Channels with `slack_workspace_id`, which is required, and `slack_channel_id`. Both hold Slack's own IDs.

**Step 2: Interpret the result.** With both filters supplied, there are three outcomes:

- One item means that the channel is set up, that is, Claude Tag has a settings record for it. Take its `slch_` ID.
- An empty list means that nothing is set up under that pair of IDs. If the channel is shared with an entire Enterprise Grid, it might be stored under the Grid's ID.
- A `404` means that the workspace isn't yours, or that it is a Grid workspace that hasn't been set up.

**Step 3: Retrieve the channel.** Put an Enterprise Admin API key in the `ANTHROPIC_API_KEY` environment variable, then pass the `slch_` ID to Get Slack Channel through the Python SDK:

```python
client = anthropic.Anthropic()

channel = client.beta.organization.claude_tag.slack_channels.retrieve(
    "slch_011CZkZmRt4vNq8sHbYw2KdX"
)

print(channel.settings.enabled)
```

**Step 4: Read nulls correctly.** This call omits `include_inherited`, so the response contains only values stored on the channel. A setting that the channel inherits comes back as `null` in the JSON. The printed `enabled` value therefore can't be trusted to say whether Claude is on; answering that question means reading what applies in the channel, inherited settings included.